**Our corporate proxy wants an auth header on every connection, and the token changes constantly, so baking it into the proxy URL is hopeless. How do I get a Claude Code self-hosted runner through it?**

Split the address from the credential. Set `HTTPS_PROXY` or `HTTP_PROXY` to the proxy's URL just as you normally would. Then start the runner with either `--proxy-authorization-command` or `--proxy-authorization-file`, which tells it where to find the value for the `Proxy-Authorization` header.

These flags need Claude Code v2.1.238 or later. Each one also has an environment variable form, listed next to it in the runner CLI flags reference. Use only one of the two, because the runner won't start with both set. Self-hosted environments, where these runners operate, are in public beta on Team and Enterprise plans.